**Does an idle session mean the turn is finished?**

*My Go loop for Claude Managed Agents breaks on every idle event. It works until a tool needs approval, then it quits halfway through. Isn't idle the same as done?*

Not always. An `anthropic.BetaManagedAgentsSessionStatusIdleEvent` carries a stop reason, and when its type is `requires_action` the session is waiting on you, for instance to answer a paused tool call. The loop has to keep streaming in that case. Leave only when the stop reason is something else:

```go
events:
for stream.Next() {
    switch event := stream.Current().AsAny().(type) {
    case anthropic.BetaManagedAgentsSessionStatusIdleEvent:
        if event.StopReason.Type != "requires_action" {
            break events
        }
    }
}
```

This applies to streams opened with the Go SDK's beta method `client.Beta.Sessions.Events.StreamEvents`. Answer each paused call at its own event, the one whose `EvaluatedPermission` is the `Ask` value.